Suppose you want to print the status of every response that a Claude API client receives, without editing each call. The beta Anthropic Rust SDK lets you wrap all of a client's requests in a function that you write once and attach when building the client:

```rust
let log = middleware::from_fn(async |request, next| {
    let response = next.run(request).await?;
    println!("{}", response.status());
    Ok(response)
});
let client = ClientBuilder::from_env().middleware(log).build()?;
```

Code wrapped around each request in this way is called middleware. It is created with `middleware::from_fn()` and attached with the builder's `middleware()` method.